**How to pilot a plugin with one group using the Plugins API**

These steps apply to an organization-owned plugin in a Claude Enterprise organization. They use installation settings, the values that control who can use a plugin, set either for the whole organization or for one group.

1. **Prepare the key.** Looking up groups takes the `read:rbac_groups` scope, and changing installation settings takes `write:plugins`. The second scope works only on the organization in which its key was created. If your enterprise has several linked organizations, create a key with both scopes in the organization that holds the plugin, or create a second key there for the write steps.

2. **Find the group.** Call `GET /v1/organizations/rbac_groups` and note the pilot group's ID, which begins with `rbac_group_`.

3. **Open the pilot.** Give the group its own setting, such as `auto_install`, through `POST /v1/organizations/plugins/{plugin_id}/installation_settings/{target}`, with the group ID as `{target}`. Keep the organization-wide value at `not_available`, and only that group's members get the plugin.

4. **Widen the rollout.** Set the organization-wide value. In the Python SDK, the target is the string `"organization"`:

```python
client = anthropic.Anthropic()

setting = client.organization.plugins.installation_settings.update(
    "organization",
    plugin_id="plugin_01Hq3vX8kZcN2mB7pR4tY9wL",
    installation_preference="required",
)

print(f"plugin_id: {setting.plugin_id}")
print(f"installation_preference: {setting.installation_preference}")
```

5. **Clean up.** Send `DELETE /v1/organizations/plugins/{plugin_id}/installation_settings/{target}` with the group's ID. A group's setting overrides the organization-wide value for its members; the two do not combine. A forgotten group setting of `available`, for instance, would hold those members at `available`.